**Troubleshooting: usage is paused in Claude Enterprise**

**Symptom: one member can't use Claude and sees a prompt to request more.**
The member has reached their spend cap, the monthly limit that applies to them. Claude Enterprise pauses usage at that point. The pause is not an outage, and nothing the member attempts is queued to run later. Access beyond the cap returns in one of two ways: the limit resets when the new month begins, or an approved request lifts it. The in-app prompt starts the second route. A request made there goes to the organization's Admins and Owners, who approve or deny it.

**Symptom: the member asked for more days ago and has heard nothing.**
The cause is often organizational. Approvals sit with Owners, but the budget is usually held by someone else, so in-product requests can sometimes wait days for a decision. Large organizations commonly move cap increase requests into their own ticketing system instead. The Spend Limits API, part of the Claude Enterprise Admin API (in public beta), supports this, because it can list, approve and deny requests as well as set limits.

**Symptom: usage has stopped across the whole organization.**
Check whether the organization prepays usage credits. In that arrangement, the organization ceiling (the top-level limit on what the organization can draw) is the remaining prepaid credit. When the balance reaches zero, usage pauses organization-wide and stays paused until credits are added. Raising one member's limit doesn't help here, since no group cap or individual override reaches beyond the ceiling. For this reason, the budget owner should be involved in every ceiling change.